**Interrupted work resumes when Claude opens a session**

Suppose quitting Claude Desktop cut off a turn in a Code tab session named auth-fix. Opening that session by hand resumes the turn, and the same happens if Claude opens it, under auth-fix's own permission mode. A user triggers this from a local session with a request such as "Open auth-fix in split view," which may bring up an approval card. The session being opened can be local or SSH. Having Claude open sessions in split view, the side-by-side layout, needs v8.23656.0 or later.